**What falls outside the Managed Agents security settings?**

*I've configured vaults, networking, and approvals. What's still on me?*

Four things remain yours in Claude Managed Agents (beta).

The first is key permissions. The settings do not limit what a key is allowed to do, so restrict it at the service that issued the key. A key that can read every customer's orders keeps that ability no matter how the deployment is configured.

The other three are components that the settings do not secure: your custom tools, your MCP servers, and your self-hosted infrastructure. Custom tools, for example, run in your application, so your code is what limits them.